**Illegal Content Reporting at Anthropic**

Illegal Content Reporting is the heading under which Anthropic provides mechanisms for user requests to remove content. A user who wants Anthropic to take content down submits the request through those mechanisms. They are separate from Anthropic's designated email address for government authorities and regulators, which handles governmental removal submissions, official requests for information or documentation, and contact from authorities.